**An empty workspace list on an older Claude API federation rule**

Reading an older federation rule from the Claude API may return no entries in `workspace_ids`, which can happen when the rule is tied to one workspace through the legacy binding alone. To control where a rule is enabled, prefer the `workspace_ids` list and the `/federation_rules/{federation_rule_id}/workspaces` sub-resource over that older mechanism. The legacy single-workspace binding appears in the `FederationRule` object under the singular name `workspace_id`.